Superseded is a status for Specification Enhancement Proposals (SEPs), the primary mechanism for proposing major changes to the Model Context Protocol (MCP). A Superseded SEP has been replaced by a newer SEP. The label is one of eight SEP statuses, and it records replacement specifically, as distinct from rejection by the Core Maintainers (Rejected) or withdrawal by the author (Withdrawn).